An engineer on a spreadsheet-analysis product knows prompt caching well. He assumes that tweaking the system prompt mid-conversation with Claude Opus 5.6 costs him a cache miss and nothing more, so he is surprised when a request is rejected.

He has met the prefix check, which the Claude API applies when thinking blocks go back to a model with preserved thinking. A thinking block's reasoning concerns exactly what preceded it: `system`, `tools`, and all earlier messages, together called the block's prefix. If that content changes, the reasoning is about something that is no longer there. His caching intuition is close, since the two mechanisms are similar, but the consequence differs. Under the prefix check, a change makes the thinking after it invalid instead of merely missing the cache. He should freeze the system prompt and put the tweak in a new message at the end.